Viceroy and Fastlike are two tools that run Fastly Compute applications locally, and the Fastly Agent Toolkit, Fastly's plugin in the Claude plugin marketplace, has a skill for each. Viceroy provides local Compute execution and testing based on WASM (WebAssembly) for Rust projects. Fastlike provides Go-based local Compute execution.